# How to Prepare the Facts for a Trade Secret Triage

The `infringement-triage` skill in the ip-legal plugin of Anthropic's claude-for-legal repository instructs Claude to check a fixed set of facts in trade secret mode. The steps below follow those checks.

1. **Collect the NDAs.** Gather the nondisclosure agreements with employees, contractors and counterparties. The skill asks about their scope, and about whether they were signed and enforced.
2. **Describe access controls by type.** Sort them into technical controls (role-based), physical controls (doors and badges) and organizational controls (need-to-know).
3. **Check marking.** Note whether documents, code and data carry confidentiality legends.
4. **Document departures and training.** Record exit interviews, the return of materials on termination, and any trade-secret policy or training.
5. **If a former employee is involved, build that record.** The skill looks at the new employer, overlapping work, when the person left, documents taken and whether they were returned, access logs, recruiting channels, and assignment and invention-assignment agreements.
6. **Read the memo's recommended next steps.** The template covers fact development needed before a decision, with access logs, prosecution history, market studies and survey evidence as its examples. It also lists evidence preservation and a hold if a litigation clock is running, and a formal opinion from counsel or routing to the IP outside counsel named in the practice profile. Where the posture is to assert the right, routing follows the `## Enforcement posture` section of `~/.claude/plugins/config/claude-for-legal/ip-legal/CLAUDE.md`.

What comes back is a list of flags for attorney review. The skill does not reach a finding of infringement or non-infringement.